**Deadline for jailbreak submissions to Anthropic's bounty?**

There isn't a submission window to hit. Anthropic's Model Safety Bug Bounty Program is ongoing, so once you have been accepted to it on HackerOne, you can file jailbreak reports through the Program whenever you have one. Acceptance is the condition: you apply first, applications are reviewed on a rolling basis, and approved applicants get a HackerOne invite. All participants must also sign a non-disclosure agreement to join. Reports should concern universal biological jailbreaks of Anthropic's Constitutional Classifiers, meaning techniques that work across a wide range of prompts, since the Program is scoped only to those.